**Which exceptions should a post-edit syntax check catch?**

*I wrapped `ast.parse` in `except SyntaxError` to check files after Claude's text editor tool touches them. I thought that was the only thing worth catching.*

Widen it to `OSError`, `SyntaxError` and `ValueError`. A Python helper for checking `str_replace_based_edit_tool` edits catches all three:

```python
import ast

def verify_changes(file_path):
    """Run tests or checks after making changes."""
    try:
        # For Python files, check for syntax errors
        if file_path.endswith(".py"):
            with open(file_path, "rb") as f:
                ast.parse(f.read(), file_path)
            return "Syntax check passed"
        return "No checks defined for this file type"
    except (OSError, SyntaxError, ValueError) as e:
        return f"Verification failed: {e}"
```

Files ending in `.py` are opened in binary mode (`"rb"`) and parsed with `ast.parse(f.read(), file_path)`, and a clean parse returns "Syntax check passed". Any other file type returns "No checks defined for this file type". If one of the three exceptions is raised, the helper returns "Verification failed:" followed by the exception text.